**Required context for genomic analysis in Claude**

Claude needs uploaded data files to perform genomic data analysis. The required context is CSV or TSV files that contain differential expression results, normalized counts, or other quantitative genomics data. With these files, Claude can run computational analysis and generate visualizations. Connecting Claude to research databases is optional: the connection adds access to outside research, but the datasets are the part that the user must provide.